**Finding out which repositories a Slack channel can reach**

Before handing Claude a GitHub task from Slack, a user may want to confirm that the channel has the right connection and can reach the repository in question. Claude Tag answers both points when asked directly in the channel with `@Claude what can you access from this channel?`. The reachable repositories are named in its response. Adding a connection that the channel lacks is something an admin can do.